A gardening-supply retailer upgraded its plant-care chat from Claude Haiku 4.5 to Claude Haiku 5.5, and two questions reached the lead developer in one week. Analytics asked why token totals rose for familiar questions. A reseller asked whether archived chats could be continued from its own account.

Each maps to a behavior change in Claude Haiku 5.5. First, identical text counts as approximately 30 percent more tokens than on Claude Haiku 4.5, with the exact rise depending on content, so prompts, `max_tokens` and cost estimates need another look. In multi-turn chats, earlier `thinking` blocks (the model's reasoning) also stay in context and add input tokens.

Second, those thinking blocks work only in the producing account or one linked to it. Unless the reseller's account is linked, archived chats should be replayed through the retailer's account.